Before launching a second brand, Yuki, who runs an online tea shop as a GmbH, has a handful of lookups to do. Is the web address she likes still free? What is on record about a wholesaler she might buy from? Which notary could she contact?

The Legistry connector for Claude has a research function for such questions. Legistry handles formation, bookkeeping and taxes for German corporations, according to its listing in the Claude marketplace, and the listing says Claude can search six things: the Handelsregister (commercial register), tax offices (Finanzämter), notaries, banks, countries and domains. The tool list includes `check_domain_availability`.

Yuki can ask Claude to check the domain, search the commercial register for the wholesaler, and search for notaries. The listing states that Claude calls read-only tools without asking back. She needs a Legistry account with at least one company to use the connector.